To begin running Claude Code sessions on its own infrastructure, an organization starts in admin settings. The feature involved is self-hosted environments, which places sessions inside the organization's network and entered Anthropic's changelog as a public beta on Aug 6, 2026. Anthropic's setup instruction is to open the entry called Manage self-hosted environments.